# Design note: how Claude Code runs git when cloning a marketplace

Adding or updating a git-hosted plugin marketplace, a catalog Claude Code installs plugins from, involves a clone. Three behaviors of that clone determine how to read its failures.

**Git can't ask for anything.** Claude Code disables git's prompts along with askpass programs, and a program configured through `GIT_ASKPASS` is disabled too. SSH runs in batch mode. A setup that depends on typing a password or passphrase therefore fails here, and only credentials available without a prompt or askpass program work. A blocked prompt leaves one of three strings in the clone's error: `terminal prompts disabled`, `fatal: unable to get password from user`, or `fatal: Cannot prompt because user interactivity has been disabled`.

**The GitHub shorthand can involve two protocols.** Consider this add, typed in a session:

```text
/plugin marketplace add anthropics/claude-plugins-official
```

With an `owner/repo` source like this one, the default is to try SSH when an SSH key for GitHub looks configured, and to fall back to HTTPS if the clone fails. Setting `CLAUDE_CODE_PLUGIN_PREFER_HTTPS=1` removes the SSH attempt.

**An authentication message can come from the address.** `Failed to clone marketplace repository:` followed by `SSH authentication failed` or `HTTPS authentication failed` has causes beyond credentials. A typo in `owner/repo`, a repository that doesn't exist, and a private repository you can't see all end in it. The repository is therefore the first thing to verify, by loading its URL in a browser or running `git ls-remote <url>` in a terminal. Credentials are the cause once the repository is confirmed to exist and you have access to it.